A platform engineer at a retailer has Claude contracts on two clouds and wrote a small proxy that retries a request on the second cloud when the first one fails. Keeping model names in step between the two has become a chore.

The Claude apps gateway, Anthropic's self-hosted service between Claude Code and a model provider, handles this job. It forwards inference to Amazon Bedrock, Claude Platform on AWS, Claude Models on Google Cloud (Anthropic managed), Google Cloud's Agent Platform, Microsoft Foundry, and the Anthropic API. Each provider it forwards to is called an upstream, and the gateway offers per-upstream model translation and failover.

Three kinds of upstream carry a gateway version requirement: Amazon Bedrock Mantle, Claude Platform on AWS, and Claude Models on Google Cloud (Anthropic managed). The engineer should check that requirement before adding any of them.